**Decision guide: how should the Claude Code VS Code extension work with your editor?**

Five settings connect the chat panel of the Claude Code VS Code extension to the files you have open. All five default to `true`, and the versions below are extension versions.

**Should Claude learn which file you are viewing?** Keep `claudeCode.attachOpenFile` on (v2.1.271 or later) and the path of the open file is added to your messages. Switch it off if you want the path sent only when it accompanies text you have selected.

**Should highlighted text go along automatically?** With `claudeCode.attachSelection` on (v2.1.300 or later), your editor selection joins the message and appears in the prompt box. If you would rather include selections deliberately, turn it off; adding a selection as an @-mention remains possible.

**Should files that git ignores be left out?** `claudeCode.respectGitIgnore` removes files matching `.gitignore` patterns from @-mention suggestions for workspace-relative paths, and from selection context in the chat panel. The selection filter also needs VS Code's `search.useIgnoreFiles` on, which is the default. It covers the chat panel only: the Claude Code CLI running in the integrated terminal can still receive text selected in those files.

**Should your edits be saved before Claude touches files?** `claudeCode.autosave` saves files automatically ahead of the Read, Edit, and Write tools. Turn it off if you don't want the extension saving for you.

**Do you want a shortcut from a problem to a prompt?** `claudeCode.showFixActions` (v2.1.331 or later) displays **Fix with Claude Code** on editor errors, warnings, and failed tests. Choosing it places a fix request in the prompt box.